At a game studio where everything runs inside a Google Cloud project, a platform engineer needs the details of one of the studio's Claude environments. She already signs in with the `gcloud` command-line tool and wants the lookup to use that login.

On Google Cloud (Anthropic managed), the beta Get Workspace endpoint is reached through `claude.googleapis.com` and authenticates with a gcloud application-default access token:

```bash
curl https://claude.googleapis.com/v1/projects/$ANTHROPIC_GOOGLE_CLOUD_PROJECT/locations/global/claudeOrganization/invoke/v1/organizations/workspaces/$WORKSPACE_ID \
    -H 'anthropic-version: 2026-10-21' \
    -H "Authorization: Bearer $(gcloud auth application-default print-access-token)"
```

She sets `ANTHROPIC_GOOGLE_CLOUD_PROJECT` to her project and `WORKSPACE_ID` to the ID of the Workspace she wants. The URL uses the location `global`, followed by `claudeOrganization/invoke` and then the usual path `/v1/organizations/workspaces/$WORKSPACE_ID`. The shell runs `gcloud auth application-default print-access-token` inline, and its output becomes the Bearer token in the `Authorization` header.